A graduate student building a question-answering tool over lab software has been judging retrieval by eye and wants one number he can track. The Claude Cookbook guide "Enhancing RAG with contextual retrieval" (September 13, 2024) provides a Python recipe for a metric called Pass@k.

Each test query lists its golden chunks, the passages that should be retrieved. A query's score is the number of golden chunks found in the top k results divided by how many golden chunks it has. Matching is strict: the retrieved chunk's `original_content`, with surrounding whitespace stripped, must exactly equal the stripped golden text.

```python
retrieved_content = doc["chunk"]["original_content"].strip()
if retrieved_content == golden_content:
    chunks_found += 1
    break
```

After `query_score = chunks_found / len(golden_contents)`, the scores are summed, divided by the total number of queries and multiplied by 100. A query with two golden chunks and one hit therefore contributes 0.5.